**Q: "The Fundamental Truth" in the bio-research plugin's optimization function skill: what is it?**

It's a statement about defaults in the Optimization Function Selection skill, which belongs to the bio-research plugin in Anthropic's knowledge-work-plugins repository. The skill claims that the default state of every new discovery is irrelevance, the default state of every new technology is non-use, and the default state of every company is death.

The skill says scientists must actively work against these defaults. They do so by choosing the right metrics for their project and scoring well on at least one axis. Each of the skill's evaluation frameworks has two axes, such as how much was learned and how general the object of study is.